Something can already work and still be slower, less clear or easier to get wrong than it needs to be for the person using it. One plugin on the Claude marketplace is meant to improve those three qualities in a working thing, and its listing adds that a request to have the Refiner take a look produces a plain-verdict review. The plugin is "What If the Refiner Built This", made by Lex from SigmaStudioz.